**What the Claude for M365 add-in needs to find on Bedrock, Vertex AI, or Foundry**

A direct connection to Amazon Bedrock or Google Cloud Vertex AI calls for one or more enabled Claude models, Claude Sonnet 4.5 or later, in both the account and the region. A direct connection to Microsoft Foundry calls for a Claude deployment in the resource Model catalog that keeps its default name, such as `claude-opus-4-8`, and not a custom one. These are the checks to make when the Claude Office add-in's connection error starts with "No Claude model" or "Model unavailable".